**Briefing: financing and tax pitfalls flagged by Anthropic's lbo-model skill**

Anthropic's lbo-model skill, found in the model-builder agent plugin of the financial-services GitHub repository, lists calculation patterns that frequently cause issues across leveraged buyout (LBO) models. Four of them concern how the deal is funded, how debt is serviced and how tax is computed.

**Balancing sections.** Some pairs of sections must be equal, with Sources = Uses as the skill's example. One item is typically the "plug," meaning the balancing figure. Claude is told to identify that item and calculate it as the difference.

**Interest.** A circular reference can arise when interest refers to a balance that cash flows affect. The skill writes the chain as Interest → Cash Flow → Paydown → Ending Balance. If interest is computed on the ending balance, the chain circles back to where it started. The prescribed fix is to calculate interest on the Beginning Balance, and on neither the average nor the ending balance.

**Paydown.** Where an LBO has multiple debt tranches (separate layers of borrowing), there is usually a priority order among them. A cash sweep, which applies cash to paying down debt, should respect that priority waterfall. Debt balances cannot go negative, so MAX or MIN functions are to be used to enforce the limit.

**Tax.** A tax formula should point to two things only: the relevant income line and the tax rate. It should not reference unrelated sections, and the skill names debt schedules as an example of one. Claude is also told to consider how losses are treated, that is, whether they create tax shields or are simply ignored.